**Already connected your own storage? What differs for a customer's**

Naming the customer and handing over the creation work are the two differences on Claude Platform. The creation work is whatever the **Create in AWS** or **Create in Google Cloud** step displays, and it goes to the customer. Naming happens through the customer's user profile, selected along with **Use this storage destination exclusively for one of your customers**, and a profile skipped here can't be set afterward. Both additions sit in the Claude Console's **Connect storage** dialog box for Enterprise Frontier Safeguards (EFS).